An IT coordinator at a school district, Grace, removes a batch of obsolete timetable files one request at a time. She keeps a spreadsheet and ticks off each row by hand, but after several requests she loses track of which reply belongs to which file.

The reply itself answers that. When Grace calls the Delete file endpoint of the Claude API's Compliance API, `DELETE /v1/compliance/apps/chats/files/{claude_file_id}`, the response includes a string field named `claude_file_id` that holds the ID of the file that was deleted:

```json
"claude_file_id": "claude_file_xyz789"
```

Her script can read this value and mark the matching row automatically. The field reports what is already gone, as the deletion is permanent and cannot be undone, so any double-checking belongs before the request.